**Q: How does a document's age affect its score in Brand Voice's discover-brand ranking?**

Age is measured by the recency factor, which makes up 30% of a brand document's score in the discover-brand skill of Tribe AI's Brand Voice plugin. There are four bands. A document updated within the last 6 months scores 1.0, one updated within the last year scores 0.7, one updated within the last 2 years scores 0.4, and anything older than 2 years scores 0.1. The reasoning is that more recent materials are more likely to reflect the current brand voice. A template last edited nine months ago would land at 0.7.